**Q: What decides the header and layout of a memo from the employment-legal termination-review skill?**

Both come from the plugin's configuration. In Anthropic's anthropics/claude-for-legal repository, the termination-review skill tells Claude to prepend the work-product header defined in the `## Outputs` section of `~/.claude/plugins/config/claude-for-legal/employment-legal/CLAUDE.md`. That header differs by user role, which is covered in the `## Who's using this` section of the same file, and it always comes first in the output.

For the layout, the skill has Claude match the memo format of the seed termination memos that the configuration references. This applies only where such a format exists.